A broad request such as "help me with cost basis" names no particular operation in TRES Finance, so Claude follows a default sequence. It authenticates with `get_viewer`, checks that a cost basis strategy is defined, runs the calculation, and finally displays the results. That sequence for general requests is prescribed by the tres-cost-basis skill, which belongs to the TRES Finance plugin for Claude Code.